**Stopping early when a web page fails to load**

A program that summarizes web pages with Claude Haiku (`claude-haiku-5-5`) needs the page's content in hand before it builds a prompt. The Claude Cookbook's Python recipe for this task therefore tests the HTTP result first. When `response.status_code == 200`, it assigns `page_content = response.text`. For every other status, it prints a failure message containing the code and ends with `exit(1)`. The `response` object comes from the application's own download, where `url` is the page address and `headers` holds the HTTP request headers:

```python
response = requests.get(url, headers=headers, timeout=30)
```

That download uses the Python `requests` library.